Step 1 of grow-pipeline, a skill in Anthropic's Small Business plugin, is a market read done inline through web research. It is scoped to what informs targeting and is not a full weekly brief. It scans public sources on competitors and the market: sites and pricing, ad and social activity, job postings, and press. It also uses the competitor watchlist if one exists, and HubSpot win-loss data when connected, which the skill calls the sharpest signal available and not public. The result reports market changes, competitors appearing in lost deals, and where demand is moving, with observed facts labeled separately from inferences.